An auto-parts marketplace matches buyers' vague descriptions to catalog numbers. Its config file holds a reasoning-depth value that tested best on Claude Opus 4.8, and the migration ticket says only "change the model name, keep the rest."

That value is the `effort` level, and a setting tuned for Claude Opus 4.8 shouldn't be carried over to Claude Fable 5.2. Run a fresh effort sweep instead, trying the levels against the marketplace's own evals, its set of test queries with known correct parts.

The ticket also needs the Claude Opus 5 migration checklist, worked through with `claude-opus-4-8` as the model ID being replaced by `claude-fable-5-2`. That list includes checking rate limits and replacing forced `tool_choice`. Where it differs from the Claude Opus 4.8 guidance, the Claude Opus 4.8 guidance wins.